On her laptop the server answers fine, but when Nkechi, a QA tester, sends requests through a temporary public address that forwards to her machine, every one fails with status 421.

She is running the HTTP transport of the MCP server quickstart for Claude Managed Agents (`managed-agents/mcp-server-typescript` in Anthropic's claude-quickstarts repository), which the quickstart says to run locally first:

```bash
bun run http   # http://127.0.0.1:3000/mcp
```

That command serves the tools at `http://127.0.0.1:3000/mcp`. The server answers 421 to any `Host` header it wasn't told about, and the tunnel's hostname is one it has not been told about. Testing through a tunnel such as ngrok or cloudflared therefore requires adding the tunnel's hostname to `ALLOWED_HOSTS`. With the hostname listed there, the server recognizes her tunneled requests.